Teaching assistants for a coding bootcamp are writing a handout on running a homework-feedback agent locally. They want students to know when startup has worked, instead of guessing from scrolling output.

For self-hosted Claude Managed Agents on Docker Compose, two commands cover it. Students run them from the release's `compose` directory once `.env` exists:

```bash
docker compose up --build -d
docker compose logs -f cma-server
```

The first command builds and starts the stack: the server, its PostgreSQL database, and the workers. The second follows the log of the server, `cma-server`. The signal to watch for is a line containing `msg="cma-server listening"`. When it appears, students press Ctrl+C to stop following the log.

The handout should add that the first build needs network access, and that this stack is for development and not for production.